**Two surfaces for one advisor: Messages API and Managed Agents compared**

Claude Platform offers the advisor, a model consulted for guidance during a turn, in two places. On the Messages API it is a server tool. In Claude Managed Agents (beta) it is part of an agent's configuration and serves the session's primary thread.

| | Messages API | Claude Managed Agents |
|---|---|---|
| How it is identified | Server tool `advisor_20260301` | `advisor` member of the `multiagent` block |
| How advice arrives | `advisor_tool_result` blocks | Thread events |

Configuration differs as well: the Managed Agents member has no `max_uses`, `max_tokens` or `caching` field.

Delivery is the larger change for client code. In Managed Agents, the platform spawns a thread called `anthropic.advisor` for each consultation, and the thread ends itself once it is done. The primary thread gets the advice as an `agent.thread_message_received` event whose `from_agent_name` holds that reserved name; the thread's lifecycle events carry it in `agent_name`. Code that looks for a tool call finds nothing, since a consultation produces no `agent.tool_use` event. It produces no `agent.thread_message_sent` event either.

Model pairing carries over between the surfaces. The pairs that Managed Agents accepts mirror the Messages advisor tool's executor-advisor table. The check happens when the agent is saved: an advisor below the minimum capability bar, or an agent model more capable than its advisor, yields a 400, while equally capable models can pair.

For the Managed Agents `model` field, Claude Opus 5.6 (`claude-opus-5-6`) is the default choice. Its advice is redacted, so the delivery event shows the client `[{"type": "redacted"}]` while the agent reads the actual advice server-side.